# How the Anthropic C# SDK delivers OpenTelemetry spans

OpenTelemetry records work as spans, which are timed operations that nest to form a trace. In a .NET program, a tracer provider subscribes to named sources of spans and passes what it receives to an exporter. The Anthropic C# SDK emits spans for its calls to the Claude API, and an application collects them by subscribing to the source pattern `com.anthropic.sdk.csharp*`.

The smallest useful setup writes every span to the console:

```csharp
using Anthropic;
using Anthropic.Core;                      // OpenTelemetryContentMode
using System.Diagnostics;                  // ActivitySource, Activity
using OpenTelemetry;
using OpenTelemetry.Context.Propagation;   // TraceContextPropagator, PropagationContext
using OpenTelemetry.Trace;

using var tracerProvider = Sdk.CreateTracerProviderBuilder()
    .AddSource("com.anthropic.sdk.csharp*")
    .AddConsoleExporter()
    .Build();

AnthropicClient client = new();
```

Notice that `tracerProvider` is never handed to `AnthropicClient`. The C# SDK offers no option for choosing a tracer provider. The subscription is the whole connection: each provider that calls `AddSource` with `com.anthropic.sdk.csharp*` receives the SDK's spans, so two subscribed providers both get them.

Order matters as well. The provider has to be registered before the first SDK call that you want in a trace, which is why the example builds it at the top of the program.

The import list covers more than this snippet needs. `Anthropic.Core` holds `OpenTelemetryContentMode`, the type that selects a content mode for traces. `System.Diagnostics` provides `ActivitySource` and `Activity` for spans that you create yourself. `OpenTelemetry.Context.Propagation` supplies `TraceContextPropagator` and `PropagationContext`, which are used to put trace context into request headers. `Anthropic`, `OpenTelemetry` and `OpenTelemetry.Trace` round out the set.